**Q: I have the code already, 0DTJ4ZZ. How do I get its description through Claude without running a search?**

Ask Claude to look it up. Claude's ICD-10 connector includes a tool named `lookup_code` for cases where the exact code is known, whether that is an ICD-10-PCS procedure code such as "0DTJ4ZZ" or an ICD-10-CM diagnosis code such as "E11.65". It retrieves the complete details for that one code: the short description, the long description, and its HIPAA transaction validity status. If you have only a disease name, an anatomical term or the first few characters of a code, the connector's `search_codes` tool is the one that fits.